An MCP tool can remain deferred although its server is configured with `alwaysLoad`, following a change in Claude Code 2.1.285. The behavior applies whether the server comes from a plugin, the Agent SDK or `--mcp-config`. To keep itself deferred, the tool sets false as the value of its own `_meta['anthropic/alwaysLoad']`.